To work with reusable, versioned agent definitions in Claude Managed Agents, a developer needs a beta header, because agent configurations are in beta on every model. Beta headers are the Claude Platform mechanism for reaching experimental features that are not yet in the standard API. For agent configurations one header value is required, and it combines the product name with a date: `managed-agents-2026-04-01`.